Making Mentimeter presentations from Claude is the job of a plugin offered in the Claude marketplace. Its page, found at claude.com/marketplace/plugins/menti, says that interactive presentations can be created with it for free, a claim made by Mentimeter, the company behind it. The plugin is called Menti, and a user adds it through the "Add to Claude" option on that page.